**How can I see which kind of file edit our people run in Cowork: edits, full writes, notebooks?**

Call List User Activity in the Claude API (`GET /v1/organizations/analytics/users`), which requires a Claude Enterprise plan and an API key with the `read:analytics` scope. Inside each row's `cowork_metrics` object, four fields split the work by tool: `edit_tool_count` for Edit, `multi_edit_tool_count` for MultiEdit, `notebook_edit_tool_count` for NotebookEdit and `write_tool_count` for Write. Each one counts only successful calls of that tool in Cowork sessions. All four are null while the file-edit metrics are not enabled for your organization, so make your parser accept null as well as a number.